The reschedule proposal in the daily-production-report skill, part of Anthropic's Claude for Manufacturing plugin, is explicitly not finite-capacity scheduling. The skill's reference file, `reschedule-scope.md`, argues that producing an optimal shop schedule is a constraint-optimisation problem. It claims that a language model asked to solve it will return a plausible-looking schedule that quietly violates constraints. The file calls that result "worse than returning nothing," since a scheduler who accepts the schedule only finds the violation on the floor.